**Scheduling Claude Code work that doesn't depend on your computer**

To have Claude run on a schedule with your machine off and no session open, the work has to run in the cloud (Anthropic-managed by default). That comes with conditions: it starts from a fresh clone, so files on your disk are out of reach; it can't repeat more often than once an hour; its connectors are set for each task; and auto mode handles permission prompts unless changed. The schedule itself survives restarts. Claude Code calls these cloud scheduled tasks.